Two parties inspect a Messages API call on Claude Models on Google Cloud (Anthropic managed), one after the other. Google Cloud goes first and controls access: it verifies the credentials and then the IAM permission that the call requires. A caller lacking that permission receives HTTP 403 from Google Cloud, and the remedy is an IAM role that grants it. Anthropic goes second and validates the request once it has been forwarded. The component doing the first checks and the forwarding is the gateway at `claude.googleapis.com`.